**The Agent SDK and LLM gateways**

The Agent SDK has no gateway-specific options. It passes environment variables to the Claude Code process that it spawns, so variables such as `ANTHROPIC_BASE_URL` and `ANTHROPIC_AUTH_TOKEN` route it through an LLM gateway, an organization's proxy to the model provider. They can come from the inherited environment or from the `env` option, shown here in Python:

```python
options = ClaudeAgentOptions(
    env={
        "ANTHROPIC_BASE_URL": "https://llm-gateway.example.com",
        "ANTHROPIC_AUTH_TOKEN": os.environ["GATEWAY_KEY"],
    }
)
```

Python merges `env` onto the inherited environment, while TypeScript's `options.env` replaces it entirely.